Each term, a music school creates a fresh set of lasting notes for its lesson-planning agent. The developer tracks them in a spreadsheet, which has drifted out of date, and now needs to find the ones made last autumn, including any that were retired.

These sets are Claude Managed Agents memory stores (public beta), and the API can answer the question without a spreadsheet. Beyond creation, stores support `retrieve`, `update`, `list`, `delete` and `archive`, reached in Python under `client.beta.memory_stores`. The `list` method accepts `created_at_gte` and `created_at_lte`, which bound the creation time from below and above, so together they isolate one term. The `include_archived` filter covers the retired stores.

From the results, the developer can `retrieve` one store, `update` a live one, or `delete` what is no longer wanted. Archiving calls for more thought, because there is no unarchive.